A warehouse software vendor gives its agent a stock-lookup function that runs on the vendor's own server. Their client collects lookup requests and answers them only when the session goes idle. During big jobs, some workers sit stalled for long stretches.

The session is Claude Managed Agents (beta), and the big job is a workflow run, a background execution of a program that runs many agents, each in its own session thread. A run's thread can wait on your client while the session stays `running`. The idle with `requires_action` comes only when no thread is working, so waiting for it leaves that thread unanswered while others are busy.

The client should answer each `agent.custom_tool_use` event when it arrives. It checks `evaluated_permission`, runs only allowed calls, and replies with a `user.custom_tool_result` whose `custom_tool_use_id` is the event's `id`. These calls can be answered from the primary stream.